Handed a landscaping quote assistant with two small functions wrapped around its Claude calls, Ines notices that neither function names the other. She wonders how a request gets from one to the next, and who finally sends it.

These functions are Anthropic SDK middleware, and they form a chain. Each one receives the outgoing request plus a next handler. For every middleware except the last, the next handler is the following middleware. For the last one, the next handler sends the request with the HTTP client. In the Python SDK the handler is called as `call_next(request)`.

With middleware A registered first and B second, the SDK passes the request to A, A forwards it to B, and B forwards it to the HTTP client. The response retraces the path: from the HTTP client to B, then to A, then to the SDK. Each automatic retry makes the whole trip again.